**My understanding is that Claude is supposed to check with me before it kicks off a Steadybit experiment. Have I got that right?**

Yes. In the Steadybit connector, tools carry annotations about their effect. Read-only tools are annotated as read-only, while starting an experiment is marked destructive. The connector's listing in the Claude marketplace spells out the consequence: "Claude asks before injecting a fault." A chaos experiment injects faults into the systems you run, and starting one is the step where the listing says Claude asks you first. The distinction separates tools that only read information in Steadybit from the act of launching a run.